**Our registry already has `sshClientPath` pointing at Git's `ssh.exe`. Can the bootstrap server just send `sshTransport` and leave the path to the registry?**

It can't. When you name an OpenSSH client for Claude Desktop's SSH remote sessions and your organization delivers configuration through a bootstrap server, the server has to return both `sshClientPath` (the client's path) and `sshTransport` (the choice of client) to Windows devices.

An available bootstrap response replaces both registry values, even when it leaves the keys out. A response without `sshClientPath` therefore cancels your choice of client. Return these Windows values only to Windows devices, since a Windows path in `sshClientPath` makes SSH connections fail on macOS and Linux devices.